Aiko is planning a Mac app in which architects review drawings together over video. People will enter a session, present to one another, and exit. She wonders whether those moments can be side effects of button handlers or deserve a place of their own in the design.

For apps built on the Zoom Video SDK for macOS, the partner-built Zoom plugin in Anthropic's knowledge-work-plugins GitHub repository has a direct recommendation: "Treat join, share, and leave as explicit transitions." Each of the three actions is modeled as a defined change from one state to another.

This advice sits beside two other items in the plugin's macOS design guidance, which are to centralize SDK access in a coordinator/service boundary and to separate render state from transport/session state. Aiko therefore writes join, share, and leave into her plan as three named transitions.